**In my Zoom Video SDK raw frame callback I allocate a fresh RGB buffer every time. That's the standard pattern, isn't it?**

The partner-built Zoom plugin's Windows guide (Anthropic's knowledge-work-plugins repository) shows a different optimization pattern. Your `IZoomVideoSDKRawDataPipeDelegate`, the class that receives raw frames, stores the RGB buffer with its width and height. `onRawDataFrameReceived` reallocates only when `GetStreamWidth()` or `GetStreamHeight()` differs from the stored size. In the code, `ConvertYUV420ToRGB` and `RenderToWindow` are the guide's conversion and drawing helpers.

```cpp
class OptimizedRenderer : public IZoomVideoSDKRawDataPipeDelegate {
    unsigned char* rgbBuffer = nullptr;
    int bufferWidth = 0;
    int bufferHeight = 0;
    
    void onRawDataFrameReceived(YUVRawDataI420* data) override {
        int w = data->GetStreamWidth();
        int h = data->GetStreamHeight();
        
        // Reallocate only if resolution changed
        if (w != bufferWidth || h != bufferHeight) {
            delete[] rgbBuffer;
            rgbBuffer = new unsigned char[w * h * 3];
            bufferWidth = w;
            bufferHeight = h;
        }
        
        // Convert and render
        ConvertYUV420ToRGB(..., rgbBuffer);
        RenderToWindow(rgbBuffer, w, h);
    }
};
```